Claude Code, Anthropic's command line coding tool, connects to a Team or Enterprise plan in three steps:

1. Confirm that your seat includes Claude Code. This check applies to Enterprise plans only.
2. Download and install Claude Code, following the installation instructions for your environment. Skip this if it is already installed.
3. Authenticate with the Team or Enterprise account.